**Q: Hi! My agent's conversations get long, and I'd love to see what the API cleared from context on a given call. Does the response tell me?**

It does, in the `context_management` field of the beta Messages API response (`POST /v1/messages`). The field is a `BetaContextManagementResponse` object or null, and it gives information about the context management strategies applied during the request. Its `applied_edits` array lists the edits that were applied:

```json
"context_management": {
  "applied_edits": [
    {
      "type": "clear_tool_uses_20250919",
      "cleared_input_tokens": 1200,
      "cleared_tool_uses": 3
    }
  ]
}
```

Those numbers are illustrative. An edit of type `clear_thinking_20251015` reports `cleared_input_tokens` and `cleared_thinking_turns` instead. Check for null before reading `applied_edits`.